# Worked example: a scaled `left_click` in TypeScript on a 1920x1080 desktop

This driver extends `BetaAbstractComputerToolset20260801`, the beta class for Claude's computer use tool in the Anthropic TypeScript SDK. It returns 1280x720 screenshots throughout the session, which matches the display's aspect ratio. Since the sizes differ, it converts points in each direction. `display` is your own desktop wrapper.

```typescript
import { ToolError } from "@anthropic-ai/sdk/helpers/beta/toolsets";

function toDisplay([x, y]: number[]): [number, number] {
  if (x < 0 || x >= 1280 || y < 0 || y >= 720) {
    throw new ToolError(`[${x}, ${y}] is outside the 1280x720 screenshot`);
  }
  return [Math.floor((x * 1920) / 1280), Math.floor((y * 1080) / 720)];
}

// Inside the subclass:
protected override async left_click(
  ctx: BetaToolsetCallContext,
  input: BetaComputerLeftClickInput
): Promise<void> {
  const point = input.coordinate ? toDisplay(input.coordinate) : input.coordinate;
  await this.display.click(point, input.text);
}

protected override async cursor_position(
  ctx: BetaToolsetCallContext,
  input: BetaComputerCursorPositionInput
): Promise<BetaComputerCursorPositionResult> {
  const { x, y } = await this.display.cursor();
  return { x: Math.floor((x * 1280) / 1920), y: Math.floor((y * 720) / 1080) };
}
```

Four calls show the behavior:

1. `left_click` with `coordinate: [200, 100]` and `text: "shift"` clicks display pixel (300, 150) while holding Shift. The method returns nothing, and Claude reads "Clicked."
2. `left_click` whose `coordinate` is null or undefined clicks at the current cursor, so `toDisplay` is skipped.
3. `left_click` at `[1300, 100]` throws `ToolError`. Pulling x back to 1279 would click a spot that Claude never chose, so the driver refuses the point.
4. `cursor_position` with the pointer at display (1500, 300) returns `{ x: 1000, y: 200 }`, in screenshot pixels.

A fuller driver would also run each `start_coordinate` through `toDisplay` and scale a `zoom` `region` by the same factor. Both tools here are `protected override async` methods, because TypeScript tools must not be arrow-function fields.